**Troubleshooting: a denied tool call ran anyway (Claude SDK tool runner in Python, C# and Go)**

*Symptom.* Your agent uses the beta tool runner from an Anthropic SDK, the helper that executes tool functions and loops until Claude stops calling tools. You inspected the assistant message that the runner yielded, rejected a tool call, and added your own messages. The tool function executed regardless.

*Cause.* Supplying messages from the loop is called a take-over, and in these three languages it doesn't block execution.

- **Python.** After `runner.append_messages(message, tool_results)`, the function still runs.
- **C#.** `runner.PushMessages(...)` adds messages without cancelling the function.
- **Go.** No take-over exists. `AppendMessages` is available, but it neither takes control of the turn nor stops the function.

*Fix.* Move the approval check into the tool itself, so that a refusal returns a "user declined" result and the real action never starts. That technique works in every SDK that has a runner. The place for the check is the tool function in Python, the tool's `Run` method in C#, and the tool's handler in Go.

*Stopping outright in Python.* Exiting the iteration with `break` does keep the function from running. The call is left pending, though, so close the runner first. In this example `approved` is your own check:

```python
for message in runner:
    if not approved(message):
        runner.close()
        break
```

*Longer-term option.* When a person must approve tool calls, a hand-written loop on the Messages API is the recommended approach, because your code decides whether each tool executes.